A knitting-pattern editor gives Claude access to a designer's text files. The developer hasn't decided how to describe the tool or what to send back when a requested name matches nothing.

Anthropic's Python example of a tool loop on the Claude API defines a tool with a `name`, a `description` and an `input_schema` requiring one string:

```python
{
    "name": "read_file",
    "description": "Read a text file from the project.",
    "input_schema": {
        "type": "object",
        "properties": {"path": {"type": "string"}},
        "required": ["path"],
    },
}
```

For each `tool_use` block, it reads the argument and answers with a `tool_result` tied to the call by `block.id`. `FILES` maps paths to contents:

```python
path = str(block.input.get("path"))
results.append(
    {
        "type": "tool_result",
        "tool_use_id": block.id,
        "content": FILES.get(path, f"File not found: {path}"),
        "is_error": path not in FILES,
    }
)
```

A missing file still gets a result, with `is_error` true.